**Permission relay in Claude Code channels**

Permission relay is a capability that a channel server can declare. Channels, in research preview, are MCP servers that push events into a running Claude Code session. When Claude reaches a permission prompt while you are away from the terminal, the session pauses until you answer. A server that declares permission relay can forward the prompt to you, letting you approve or deny it remotely. Anyone able to reply through the channel can approve or deny tool use, so allowlist only senders you trust with that authority.